**The Rollback Triggers section of `/deploy-checklist`**

Rollback Triggers is the final section of the template produced by `/deploy-checklist`, a skill in the Engineering plugin from Anthropic's knowledge-work-plugins repository. It names three conditions for rolling a deploy back. The template fixes no values for them; each has a bracketed placeholder to fill in:

```markdown
### Rollback Triggers
- Error rate exceeds [X]%
- P50 latency exceeds [X]ms
- [Critical user flow] fails
```

P50 latency is the median latency, given here in milliseconds.